A dairy processor uses a Claude-powered maintenance-log summarizer and brought its own storage and its own encryption key. Its IT manager asks the vendor, "If we ever want the key shut off, is that our action or yours, and what does it cover?"

It is the processor's action. In Enterprise Frontier Safeguards (EFS) on Claude Platform, whoever holds a key can revoke it, and the revocation applies to the traffic that uses that key. The processor holds its key, so it can revoke it for the traffic that uses it.

The same rule explains why a customer that needs the ability to revoke should hold its own bucket and key, since a key held by the vendor is the vendor's to revoke. In normal operation the processor should plan to keep the bucket, the key, and Anthropic's access to both.